**My team has habits built around skill names like `call-summary` and `forecast`. Will those names break when we move to version 2.0 of Anthropic's Sales plugin?**

They won't. Version 2.0 of Anthropic's Sales plugin, published in anthropics/knowledge-work-plugins, keeps nine existing skill names working, and those skills were rebuilt on the new ones:

- `account-research`
- `call-summary`
- `forecast`
- `call-prep`
- `daily-briefing`
- `draft-outreach`
- `pipeline-review`
- `competitive-intelligence`
- `create-an-asset`

Both names you mentioned are on the list. Be aware that a retained name does not always mean identical output: two of the nine, `create-an-asset` and `forecast`, behave differently in version 2.0.